**Repeated reads and invalid UTF-8**

Two file-reading behaviors changed in version 0.3.317 of the Claude Agent SDK for TypeScript. Reading a file again with the Read tool gives back its content, and the `FileReadOutput` type in `sdk-tools.d.ts` lost its `file_unchanged` variant. Separately, when a file has bytes that are not valid UTF-8 and decoding replaces them, the utf-8 answer from `readFile()` flags this with `lossy` set to `true`.